**Which ID goes first when adding a workspace to a telemetry destination?**

*Q: In the Anthropic TypeScript SDK I call `telemetryDestinations.workspaces.list(destinationID, ...)`, so I figured `add` and `remove` also start with the destination ID. Right?*

A: No. `list` leads with the destination ID, but the beta methods `add` and `remove` lead with the workspace ID:

```ts
await client.beta.organization.telemetryDestinations.workspaces.add(workspaceID, { ...params });
await client.beta.organization.telemetryDestinations.workspaces.remove(workspaceID, { ...params });
```

They share the path /v1/organizations/telemetry_destinations/{destination_id}/workspaces/{workspace_id}. `add` attaches the workspace with a POST and returns a `BetaTelemetryDestinationWorkspace`. `remove` detaches it with a DELETE and returns a `BetaDeletedTelemetryDestinationWorkspace`. If you copied a `list` call as a starting point, change the first argument.